Anthropic's result that Claude Fable 5.2 cost less on coding tasks at `high` and `xhigh` effort once a large token budget was removed has a limited scope. It concerns words in the prompt, where the agent's harness code shows the model a token total for the task and the amount left. A developer should not extend the finding to the Claude API's task budgets, since that beta feature lay outside what was tested.